**Does the cache diagnostics result trickle in over a stream like text does, so I have to stitch it together?**

No stitching is needed. Cache diagnostics reports where two consecutive Claude API requests diverged, and in a streaming response the full `diagnostics` field arrives on the `message_start` event. With the Python SDK, you can iterate `stream.text_stream` as usual and read the field from the final message. Here `r1` is the previous response, `history` is the conversation so far, and `client` is an `anthropic.Anthropic()` instance.

```python
with client.beta.messages.stream(
    model="claude-opus-5-6",
    max_tokens=1024,
    cache_control={"type": "ephemeral"},
    messages=history,
    diagnostics={"previous_message_id": r1.id},
) as stream:
    for text in stream.text_stream:
        print(text, end="", flush=True)
    r2 = stream.get_final_message()

print(r2.diagnostics)
```